**Questions a procurement team asks about Claude in Microsoft Foundry**

*What is being purchased?*
Access to Anthropic's Claude models through Microsoft Foundry, using Azure-native endpoints and Azure-native authentication. Developers call the models with one of Anthropic's client SDKs, with direct HTTP requests such as cURL, or with the `ant` CLI. Features such as the 1M-token context window are available on this route.

*How does the spend show up?*
Usage is billed in Claude Consumption Units and paid through the Azure Marketplace. The customer manages those costs through its Azure subscription.

*What is Anthropic's role, and whose terms apply?*
Anthropic acts as an independent processor for Microsoft. A customer who uses Claude through Foundry is subject to Anthropic's data use terms, published at https://www.anthropic.com/legal, and Anthropic provides its safety and data commitments.

*Where do prompts and completions go?*
Foundry has two hosting options, Hosted on Azure and Hosted on Anthropic, and this answer covers the first. For a deployment hosted on Azure, Anthropic processes prompts and completions on Azure infrastructure and stores retained content there. Retained content includes anything that Anthropic's safety systems flag for Anthropic to review.

*Does any data from an Azure-hosted deployment sit outside Azure?*
Yes. Operational data that contains no prompts or completions is kept on Anthropic's systems outside Azure. Safety classifier scores, identifiers, and usage and billing data are examples.

*Is there anything to read before the first request?*
An organization with data retention or HIPAA requirements should review the data handling terms for Claude in Microsoft Foundry before it sends data.